**One agent configuration, memory divided three ways**

A coding assistant built on Claude Managed Agents serves several projects from a single agent configuration. House coding standards should be readable in every session and editable in none, so they sit apart from what each session writes. Notes for one project should stay with that project. A finished project's notes should be archived when it wraps up, on a schedule unrelated to the standards. Shared reference, product structure, and differing lifecycles all point to the same beta feature: attaching multiple memory stores to a session.